alteryx-designer is a skill in the Alteryx plugin for Claude that inspects, builds, edits, runs, repairs and validates Alteryx workflows, macros and analytic apps. The artifacts it handles include `.yxmd`, `.yxmc` and `.yxwz` files. Among the uses given in the plugin's claude.com marketplace listing are data preparation and reconciliation.